The identity provider (IdP), such as Okta, Microsoft Entra ID, or an equivalent, holds group definitions and membership for a Claude Enterprise organization. Claude reads them through the identity sync. When groups sync, the IdP is where an admin changes who is in a group. The permissions of that group are changed elsewhere, in Claude Enterprise Organization settings. Administrators commonly mix up these two places.